# Briefing: The Part CLAUDE.md Plays in the Code Review Plugin

CLAUDE.md files hold a repository's guidelines, and they shape several stages of the `/code-review` command in Anthropic's Code Review Plugin.

**Early collection.** The command has seven steps. After deciding whether the pull request (PR) needs a review, it gathers the relevant CLAUDE.md files as its second step. It then summarizes the changes, launches 4 parallel agents, scores each issue from 0 to 100 for confidence, filters out those below 80, and outputs the review.

**Half of the agents.** Two of the four agents, #1 and #2, audit for CLAUDE.md compliance. The other two look elsewhere: Agent #3 scans the changes for obvious bugs, leaving pre-existing issues aside, and Agent #4 studies git blame and history for context-based issues.

**An exception in the filter.** General quality issues are treated as false positives unless CLAUDE.md covers them. The other filtered categories carry no such condition. They are pedantic nitpicks, issues that linters will catch, issues with lint ignore comments, code that looks like a bug but isn't, and issues that predate the PR.

**Upkeep.** Two of the best practices in the plugin's README concern these files directly: maintain clear CLAUDE.md files for better compliance checking, and update them based on recurring review patterns. The README's remaining advice is to run the command on all non-trivial pull requests, to trust the 80+ confidence threshold, and to take the agents' findings as a starting point for human review.